**Q: How many Postgres connections does the Claude apps gateway use?**

It depends on how many replicas you run. Each replica of the Claude apps gateway opens up to `store.max_connections` Postgres connections, and the default is five. The limit applies per replica and not to the whole deployment, so four replicas at the default can open up to 4 × 5 = 20 connections.

The sizing rule is that replicas × `store.max_connections` must stay at or below the number of connections that the database has left for the gateway. That number is the database's `max_connections` minus what the database reserves and what other clients hold. For replicas, count the most that run at once, including the extras that a rolling update starts.